**Raising effort broke a no-thinking request to Claude Opus 5**

A Claude Opus 5 request that runs without thinking works at effort `high`, then fails with HTTP 400 once effort is raised to `xhigh`. The cause is a rule of the Messages API for this model: thinking may be switched off only while effort is `high` or lower. Either bring `output_config.effort` back down, or remove `{"type": "disabled"}` from the `thinking` field so that `xhigh` or `max` runs with thinking. A valid pairing looks like this:

```json
"thinking": {"type": "disabled"},
"output_config": {"effort": "high"}
```